Confirming what actually loaded inside the container is the recommended follow-up to any change in @Claude's configuration. The way to do it is to open a new thread and ask Claude there to run `debug-plugins`, a diagnostic skill that inspects mount directories, the launch command and startup logs. This check appears as "Verify with the debug skill" in the best practices of `config-guide`; both skills are included in claude-tag-troubleshoot, Anthropic's Claude Code plugin for setting up and debugging @Claude.